**Our CI tags every image with the git SHA. Fine for the self-hosted Claude Managed Agents images on Kubernetes?**

That won't match what the charts look for. Both Helm charts expect images tagged with the release's version, which is the part of the release archive's name after the `v`, for example `1.2.3`. Set `TAG` to that.

You build three images yourself and push them to a registry that the cluster can pull from:

- `$REGISTRY/cma-server-image:$TAG`
- `$REGISTRY/cma-dispatcher:$TAG`
- `$REGISTRY/cma-sandbox:$TAG`

Whatever you used as `REGISTRY` then goes into the chart value `image.registry`. With `REGISTRY=us-docker.pkg.dev/my-project/cma`, the values file reads:

```yaml
image:
  registry: us-docker.pkg.dev/my-project/cma
```